The morning after publishing a solar-proposal writer, its QA tester runs the signup with her work account as a final check. The approval page shows no organization to pick, and she is sent back with a failure.

That result is expected in linked billing on Claude Platform OAuth (beta). Her only Claude organization is the one that owns the app, and once an app is live, the approval page has nothing to offer such a person. Clicking the button back to the app produces `error=access_denied`.

Customers can meet the same empty page for other reasons, including these:

- They hold neither the Admin nor the Billing role in any Claude organization.
- Their only organizations are of a kind that can't link.

Each case reports `the user declined the request`, so asking about the account and role is how support narrows it down.